Someone who answers an Anthropic survey, joins one of its research studies, or is interviewed through Anthropic Interviewer may want to know which privacy terms cover that activity. Participation is the trigger: taking part in any of these brings a dedicated document into effect, on top of the main Anthropic Privacy Policy. That document is called the Supplemental Anthropic Interviewer Privacy Policy.